**Q: What checks happen before anything ships in the `enterprise-devops` deployment orchestrator?**

They belong to the Validation phase, the second step in the process of the example deployment-orchestrator agent. That agent is part of `enterprise-devops`, the advanced sample plugin in the plugin-structure skill of Anthropic's plugin-dev plugin. Validation follows Planning and precedes Execution, and the agent file gives it four tasks:

- Verify environment readiness
- Check resource availability
- Validate configurations
- Run pre-deployment tests

Services are deployed in the next phase, Execution. Smoke tests are not among the Validation tasks; they are listed under Verification, the phase that comes after the services have been deployed.